Whenever a travel agent's booking site wants to confirm who he is, it emails a short code. He leaves what he is doing, digs through his inbox, and copies the digits over so that Claude's browser task can continue.

Claude in Chrome, the browser extension, can shorten that trip. During a sign-in, Claude can look for a one-time code in his connected apps, such as email, and ask him to approve it. With his email connected to Claude, his part is the approval.

This works in chats and Claude Cowork tasks when Claude Desktop is open on macOS or Windows, so he keeps the desktop app running. It isn't available for some organizations, including those that have enabled HIPAA.